**Annotated snippet: a Rust video pipeline hands off a slow encode**

A media service written with Anthropic's Rust SDK gives `claude-opus-5-6` a custom tool that re-encodes a video, a job that takes several minutes. It uses async tools on the Claude Messages API: the application answers the tool call at once with a `tool_result` block whose `status` is running, and sends a second `tool_result` block for the same call when the encode finishes. Three expressions carry the setup.

```rust
// (1) the client
anthropic::ClientBuilder::from_env().max_retries(10).build()?

// (2) the wait tool, chained onto the request
.add_tool(WaitTool20261101::new().max_wait_seconds(600))

// (3) the immediate answer to the slow call
call.result("The encode has started.").status(ToolResultBlockParamStatus::Running)
```

*Note 1.* Ten retries help the loop get through a short API overload while an encode is still in flight.

*Note 2.* The wait tool is what the model calls when it has nothing to do or say until a result arrives. The 600 is the longest single wait in seconds. The API tells the model this limit, and the application enforces it, because the waiting happens in your code.

*Note 3.* The block starts from `call.result("...")`. Rust also offers `error_result()`, which is the wrong starting point here: it sets `is_error`, and one `tool_result` block may hold `status` or `is_error` but not the two together. The rule isn't specific to Rust. Whenever a helper in any SDK fills in `is_error` on your behalf, skip the helper and construct the block directly.

Rust is one of seven SDKs besides Python that provide both the wait tool and the `status` field. The others are TypeScript, C#, Go, Java, PHP and Ruby.